Rosalind runs operations for a mid-sized catering company and heard a colleague mention an Anthropic app in which Claude contacts you before you ask it anything. She wanted to watch it working and put questions to the people who made it, so she looked for a live event she could fit around her calendar.

The event was Anthropic's webinar "Meet Claude Duet: Your Proactive Agent for Work." It was scheduled as a live session on Dec 17, 2026, running from 11:00 AM to 12:00 PM PT. The team that built Claude Duet was set to present it, and the hour was planned to wrap up with live Q&A. For Rosalind, that meant blocking one hour, converting Pacific Time to her own time zone, and saving her questions for the closing segment.